**I verified my identity in Anthropic's Verification Portal a while ago, so I can fill in our vendor-link application alone, yes?**

Probably not. Prior verification only spares you the government ID and selfie, which are needed just from applicants who haven't verified their identity in the portal. Most other answers in the application for zero data retention or Enterprise Frontier Safeguards (EFS, in beta) come from other teams, so ask early. Legal has the legal name and addresses, the registration country, number, and date, and the majority owner with any record of ownership. Finance supplies at least one publicly available figure with its source: revenue, valuation, funding raised, or number of employees. You'll need input from your cloud admins, Product, and Security as well.